During a test session, a QA tester on a language-exchange app taps the mute button and the camera toggle on her iPhone, and nothing seems to change. The app uses Zoom's Video SDK, and she needs to tell the developer where to look.

The Zoom plugin's iOS troubleshooting guide, in the Video SDK skill of Anthropic's `knowledge-work-plugins` repository, treats this as media controls that appear stuck and gives two directions. One is in the code: verify the sequencing of delegate callbacks, meaning the order in which the app's delegate receives events, along with the app's state transitions. The other is on the device: confirm that the camera and microphone permission prompts were accepted. The tester can check the permission prompts herself, and she can pass the callback ordering and state transitions to the developer as the remaining items to verify.